**How do I look up the length and headcount of one Zoom Video SDK session?**

The Zoom plugin's minutes-calculation guide (anthropics/knowledge-work-plugins) calls `GET https://api.zoom.us/v2/videosdk/sessions/{sessionId}` and sends an access token in an `Authorization: Bearer` header. Its sample uses axios:

```javascript
const response = await axios.get(
  `https://api.zoom.us/v2/videosdk/sessions/${sessionId}`,
  {
    headers: { 'Authorization': `Bearer ${accessToken}` }
  }
);
```

From `response.data`, the sample reads five fields: `session_name`, `start_time`, `end_time`, `duration` and `participant_count`. A code comment identifies `duration` as total session minutes, and `participant_count` gives the headcount. The guide calculates participant-minutes, the Video SDK billing unit, in a separate step that uses the session's participant list.